**MCP connector and Files API: shared between two surfaces**

The MCP connector (beta) and the Files API (no beta label) are Messages API features on Claude Models on Google Cloud (Anthropic managed), the Claude API that Anthropic runs behind a Google Cloud project. Both also work with Claude Managed Agents. The client-side MCP helpers listed under the connector are in beta as well. This overlap applies to some Messages API features and not to all of them; each feature's page has an Availability section with the details.